**Summaries that let the user decide whether to dig deeper**

A summary of workplace search results should leave the reader able to judge whether further investigation is worthwhile, so it needs sufficient detail for that decision. Important caveats and nuance must survive the condensing. Whenever the set of results was large, an offer of more detail is required. These expectations for Claude are among the summarization rules of knowledge-synthesis, the enterprise-search plugin skill in Anthropic's knowledge-work-plugins repository.